**Q: How do I control how often Claude Code checks on my MCP server's task?**

Set `pollIntervalMs`, an optional field giving the milliseconds between Claude Code's `tasks/get` status requests. Put it in the task you return from `tools/call`; Claude Code also reads it again from every `tasks/get` response, so you can change the pace as the job proceeds.

Outside the cloud, Claude Code clamps the value to between 250 and 30000, so `100` becomes 250 and `60000` becomes 30000. When the field is absent or `null`, it uses 2000. Cloud sessions and claude.ai chats follow different intervals, and checks there can come less often than your value asks.